**Who decides whether a paused tool call goes ahead in Claude Managed Agents? I searched the C# SDK for an approve function and came up empty.**

You do. In the beta Managed Agents API (`client.Beta`), a tool call whose evaluated permission is `"ask"` pauses for approval, and the decision comes from a function that you write. It receives the tool's name and its input, which in C# is an `IReadOnlyDictionary<string, JsonElement>`, and it can either ask a person or apply a rule of your own. Two limits apply: deny when nobody is watching the run, and never allow every paused call.

```csharp
// Your own function. This version suits an unwatched run.
bool Approve(string name, IReadOnlyDictionary<string, JsonElement> input) => false;
```

Report the outcome with a `BetaManagedAgentsUserToolConfirmationEventParams` whose `Result` is `"allow"` or `"deny"`.